# Decision guide: cURL, the SDK, or the `ant` CLI for Claude on Amazon Bedrock

Amazon Bedrock has two endpoints for Claude. `bedrock-mantle` serves the Messages API, and `bedrock-runtime` serves the `InvokeModel` and `Converse` APIs. The endpoint determines which tools are available.

**Can the `ant` CLI be used?** It does not sign requests for `bedrock-mantle`, so choose cURL or the SDK for that endpoint. The CLI can call `bedrock-runtime`.

**Choose cURL for a direct HTTP call to `bedrock-mantle`.** The `--aws-sigv4` option names the region and `bedrock-mantle`, `-u` carries the access key pair, and the session token travels in a header:

```bash
curl https://bedrock-mantle.us-east-1.api.aws/anthropic/v1/messages \
  --aws-sigv4 "aws:amz:us-east-1:bedrock-mantle" \
  -u "$AWS_ACCESS_KEY_ID:$AWS_SECRET_ACCESS_KEY" \
  -H "x-amz-security-token: $AWS_SESSION_TOKEN" \
  -H "content-type: application/json" \
  -H "anthropic-version: 2026-10-21" \
  -d '{
    "model": "anthropic.claude-opus-5-5",
    "max_tokens": 1024,
    "messages": [
      {"role": "user", "content": "Hello, Claude"}
    ]
  }'
```

**Choose the SDK when the call belongs in a program.** In Python, the Bedrock client is `AnthropicBedrockMantle`:

```python
from anthropic import AnthropicBedrockMantle

client = AnthropicBedrockMantle(aws_region="us-east-1")

message = client.messages.create(
    model="anthropic.claude-opus-5-5",
    max_tokens=1024,
    messages=[{"role": "user", "content": "Hello, Claude"}],
)

print(next(block.text for block in message.content if block.type == "text"))
```

Both versions send the same three fields: `model`, `max_tokens`, and `messages`. The Python version then reads the reply from the first text block of the response content.

| Situation | Tool |
| --- | --- |
| Shell call to `bedrock-mantle` | cURL |
| Application code calling `bedrock-mantle` | SDK |
| CLI call to `bedrock-runtime` | `ant` |